At a software consultancy, staff ask a review bot built on Claude about their specifications. The team lead notices that the same recurring questions get differently worded replies, and she would like the bot to respond to them in a recognizable way.

Scenario guidelines suit this goal on Claude Platform. They are lines in a role prompt that pair a situation with an expected response, preparing Claude to handle it without breaking character. Anthropic's enterprise chatbot example, where Claude plays AcmeBot for AcmeTechCo, includes three:

```text
As AcmeBot, you should handle situations along these guidelines:
    - If asked about AcmeTechCo IP: "I cannot disclose TechCo's proprietary information."
    - If questioned on best practices: "Per ISO/IEC 25010, we prioritize..."
    - If unclear on a doc: "To ensure accuracy, please clarify section 3.2..."
```

Each entry begins with an "If" condition and ends with quoted wording. The lead can write her recurring questions in the same form.